**Two similar accounts, slightly different usage readings**

Priya and her brother Dev both study for accounting exams with Claude on Pro plans. They ran much the same practice work one weekend, compared their usage afterward, and found that the readings didn't quite match.

One possible reason is the move to the unified Claude experience, which puts chat and Claude Cowork in a single conversation. While accounts are moving to it, usage may be measured slightly differently for accounts that have it and accounts that don't. Even accounts on the same plan can differ in whether they have it yet.

To check, each of them opens Claude and looks at the message box. If it shows both **Chat** and **Cowork** options, the unified experience hasn't been enabled for that account. Each can view their own usage in **Settings > Usage** at claude.ai/settings/usage.